**In my experience, an egress allowlist entry for the registry is all a package install needs. Does the `packages` setting in Claude Managed Agents work that way?**

It doesn't. When a Claude Managed Agents (beta) environment uses `limited` networking, the deny-by-default policy, `packages` depends on a dedicated flag, `allow_package_managers`, which defaults to `false`. If the flag isn't `true`, the request fails with a 400, and listing the registry in `allowed_hosts` is not enough to avoid that. Set it explicitly:

```json
{
  "networking": {
    "type": "limited",
    "allow_package_managers": true
  }
}
```

This opens PyPI, npm and similar registries. It adds no hosts for the `web_search` and `web_fetch` tools, which under `limited` networking are bound by `allowed_hosts`.